Testing on his laptop over plain HTTP, Chidi sees the extension details from his MCP server's JSON description on screen, but the MCP Inspector web client never acts on them.

Those details are `extensionsInfo` entries on the remotes (endpoints) of a Server Card, the static document describing a remote MCP server. In Inspector 2.21.0 and later, **Extensions info**, within the **Server Card** section of **Connection Info**, badges an entry **Untrusted** and states one of five reasons:

- "Card fetched over HTTP"
- "Card hosted on another origin"
- "Redirected from another origin"
- "Inline catalog entry"
- "Remote URL has unfilled variables"

Chidi's setup fits the first. An untrusted entry is displayed for information and is never used. To become **Trusted**, the card must come over HTTPS from the remote URL's own origin without a cross-origin redirect.